Before calling `resources/list` or `resources/read`, a Model Context Protocol (MCP) client can check whether the server handles those methods at all. They belong to the resources primitive, which covers contextual data such as file contents, database records and API responses. In protocol version `2026-07-28`, a server shows its support in the capabilities that `server/discover` returns, where the entry reads `"resources": {}`.